A shared services manager finds that his three testers record their results in three different layouts, and reviewers keep asking for missing details. He wants one document format per control.

The sox-testing skill in Anthropic's Finance & Accounting plugin (anthropics/knowledge-work-plugins) generates a testing workpaper template for each SOX control. The header records the control's ID, description, owner (filled in by the tester), type, frequency, key status, assertions and testing period. A test objective follows: whether the control operated effectively throughout the testing period. Next come test procedures, expected evidence such as a signed approval form, and Pass/Fail results per sample. An exceptions table captures description, root cause, compensating control and impact. The conclusion and two sign-offs finish the page:

```
Tested by: ________________  Date: ________
Reviewed by: _______________  Date: ________
```

Qualified financial professionals should review workpapers before use in audit documentation.